**`ttlMs` and `cacheScope` in MCP results**

`ttlMs` and `cacheScope` are the two caching fields added by the Model Context Protocol (MCP) proposal SEP-2549 (created 2026-04-09, Final). The first says how long a response stays fresh, and the second says who may cache it. They belong to the result objects returned by five methods:

- `tools/list`
- `prompts/list`
- `resources/list`
- `resources/read`
- `resources/templates/list`

SEP-2549 records the design as accepted; the current MCP specification is authoritative for present requirements.